Hannelore runs enzyme assays, and fresh measurements arrive every few days. Her habit is to start each analysis from a blank page, because the previous write-up assumed things that the latest batch has already overturned.

The ToolUniverse integration for Claude suits work where the evidence keeps arriving. In human-AI collaboration, ToolUniverse supports a continuous loop with four parts: generating hypotheses, making information-seeking tool calls, executing research objectives, and refining internal models as new experimental data come in and insights are generated.

Hannelore installs the ToolUniverse desktop extension from inside the Claude Desktop App, which gives Claude access to 600+ vetted scientific tools. She can work with Claude on a hypothesis, have it look up supporting information through those tools, and then bring her newest assay results so that the analysis is revised in light of them.